Code written against the Claude API can mostly count on the same features after a move to the Google Cloud platform that Anthropic operates. The review before such a move concentrates on the listed exceptions: whether the code uses fast mode, MCP tunnels, a particular computer use tool version, self-hosted sandboxes or user profiles, for example. Outside the exception list, availability on Claude Models on Google Cloud (Anthropic managed) equals first-party availability, and Vertex AI's support status is the wrong reference.